**"Contact your IT administrator," and you are the IT administrator**

Dale, a sysadmin at a logistics firm, pushed a one-line settings file and planned to email everyone the server address separately. Now developers who try to sign in to Claude Code stop at "Contact your IT administrator."

His managed settings set `forceLoginMethod` to `"gateway"` but gave no URL for the company's Claude apps gateway, the self-hosted service that handles corporate sign-in and forwards requests to the model provider. In managed settings, `forceLoginMethod` alone leaves the developer at that message. The terminal's login picker has no gateway option to select either.

Dale fixes it by deploying the URL in the managed settings file, with the full set of three keys:

```json
{
  "forceLoginMethod": "gateway",
  "forceLoginGatewayUrl": "https://claude-gateway.internal.example.com",
  "parentSettingsBehavior": "merge"
}
```

`/login` now opens the **Cloud gateway** screen with the address filled in.